**Agent SDK: remote MCP server demands auth, no token configured. Does the run crash?**

No, the run keeps going. When an MCP (Model Context Protocol) server that you configured in the Claude Agent SDK answers with an authorization challenge, and Claude Code has no token to send, the SDK marks that server with one of two statuses: `needs-auth` or `failed`. Whichever status it gets, the agent run continues without that server's tools.

The two statuses point to different causes. `needs-auth` means Claude Code found no sign-in it can use for the server. `failed`, with an `error` beginning `Couldn't read the stored credentials` or `A request to MCP server`, means Claude Code couldn't read its credential store.